The quickdesign skill in anthropics/claude-plugins-community requires the plan summary that Claude shows the user to list auto-subtitling as its own cost line, apart from video generation, together with a total. Its example, with costs in QuickDesign credits (cr) and R2V meaning reference-to-video, reads: "Plan: 3-segment UGC video (Seedance R2V) → 1500cr + auto-subtitle on final 36s concat → 36cr. Total: 1536cr. OK?"